**Getting corrections into the accounting system without retyping**

Thabo, controller at a furniture importer, has a set of correcting journal entries on screen from a bank reconciliation that Claude ran in Cowork, the workspace in Claude. His plan was to retype each one into the company's accounting system, which invites typos.

A follow-up prompt in the same Cowork conversation avoids that. Claude can export the journal entries as a CSV file, a plain comma-separated format, for import into an accounting system.

The order is review first, export second. Thabo checks the entries, and once he is satisfied he writes: "These entries look correct. Please export them as a CSV file I can import." Files that Claude creates appear in the Outputs panel of Cowork's sidebar as they are generated, and Thabo then imports the CSV into his accounting system.